A graduate student studying AI partnerships asks whether information ever flows back from a customer to the company that makes the model, or whether the customer only buys access.

Anthropic's case study on Emergent describes an exchange in both directions. Emergent builds autonomous coding agents with Claude. At the time of the case study, it was collaborating with Anthropic in four areas: production performance benchmarking, multi-agent orchestration patterns, long-context optimization and real-world reliability metrics. Multi-agent orchestration refers to different Claude instances handling specialized tasks. Emergent's testing and evaluation data helped Anthropic understand production applications, while model improvements directly enhanced the Emergent platform's capabilities. CEO Mukund Jha described the shared goal as "making software development accessible to anyone who can describe what they need, regardless of technical background."